**When the git proxy wipes "global git config", that's only `~/.gitconfig`, right? I could move my settings to `~/.config/git`.**

Moving them there won't save them. A Claude Code self-hosted runner started with `--use-anthropic-git-proxy` (Anthropic serves git for its sessions) deletes and replaces all three of these, without a backup:

- `~/.gitconfig`
- the file that `GIT_CONFIG_GLOBAL` names, if you set it
- the whole `$XDG_CONFIG_HOME/git` directory, by default `~/.config/git`

Keep settings that aren't secret, such as identity and `safe.directory`, in the system git configuration instead. In a Dockerfile, that looks like this:

```dockerfile
RUN git config --system user.name "Claude" && \
    git config --system user.email "noreply@anthropic.com"
```

Run the runner as a dedicated user or in a container, never as your own user. Self-hosted environments are in public beta on Team and Enterprise plans.